**`tool_name_conflict`**

`tool_name_conflict` is the value of `error.details.error_code` on a 400 error from the Claude Messages API. It appears when a `tool_definition`, a full tool definition sent in a mid-conversation system message, reuses a name that belongs to a different type of tool. Moving to a newer version of the same tool doesn't trigger it, because a version change isn't treated as a type change. The error belongs to the inline tool definition beta, enabled with `inline-tools-2026-09-15` on models that support mid-conversation system messages.